Every request from a bicycle retailer's Claude API chatbot includes the complete warranty booklet pasted into the prompt. One engineer proposes paying less for the repeated text. Another proposes cutting the booklet out. Their manager adds both estimates together and likes the total.

The total cannot happen, because the two proposals claim the same tokens. Prompt caching rebills the byte-stable booklet at the cache-read rate of the model in use. Input hygiene removes it from the request. Once the booklet is deleted there is nothing to cache, and while it is cached the deletion saving has not been taken. Savings ceilings that overlap like this are mutually exclusive. The team should compute each one on its own, rank them, and reduce the lower-ranked ceiling by its overlap with the higher one, so the booklet's tokens are counted once.